PR Steward works on open GitHub pull requests as the Claude GitHub App, but its pushes aren't confined to the pull request's branch. In an Anthropic-hosted environment, a session can push to any branch in that repository, provided GitHub lets the Claude GitHub App push there. Anthropic's service allows such pushes, and GitHub's branch rules are the way to control them.